Amara writes prompts that sort customer complaints for an appliance retailer. She wants the model to work through each case step by step before it picks a category, and her sample cases show only the final label, with no reasoning behind it.

Two methods of the prompt improver in the Anthropic Console, announced on October 14, 2024, address this. The chain-of-thought reasoning method adds a dedicated section for Claude to think through problems systematically before responding; Anthropic says the aim is better accuracy and reliability. The example enrichment method augments the existing examples with chain-of-thought reasoning that aligns with the newly structured prompt. Running Amara's prompt through the improver would give it a reasoning section, and her sample complaints would gain reasoning that matches it.